The cold-start interview in the ai-governance-legal plugin (Anthropic's claude-for-legal repository) counts contracts as part of a company's AI regulatory footprint. It asks whether enterprise customers require AI disclosures, impact assessments or AI-specific DPA (data processing agreement) terms. A practical calibration question follows later in the same part: "Some teams are in full compliance mode for one or more AI-specific regimes; others are focused primarily on contract commitments from enterprise customers. Where are you on that spectrum?"